**Can I swap an end customer's user profile for a new one whenever I like?**

*We're reorganizing some records, and I'd like to issue fresh Claude Platform user profiles for customers who get zero data retention. Any limits?*

There are. The expectation is that an end customer keeps the same user profile. If a replacement can't be avoided, make no more than one change in any 30-day period for that customer. Order matters too: mark the new profile as eligible for zero data retention (ZDR) first, and only afterward start sending its ID on requests. Marking means updating the new profile with `POST /v1/user_profiles/{id}`, setting `efs_edc_20261119` in `policy_attestations`, and sending the `platform-efs-attestation-2026-11-05` beta in the `anthropic-beta` header.